**Code review checklist, please: what can a router get wrong at the moment it moves a Claude conversation to another model?**

On the Claude API, changing `model` is not itself an edit and never fails the prefix check, which verifies that the conversation before a thinking block is unchanged. The bugs are things the switch sets off, and there are three kinds:

1. Stripping thinking blocks, or rebuilding the history from what each model was shown.
2. A re-rendered `system` prompt or tool list that persists past the switch, such as a fallback banner that stays.
3. A request shape the target model does not accept: a `thinking` configuration it rejects, or mid-conversation `role: "system"` messages on a model like Claude Sonnet 5.

A model that merely cannot read earlier thinking is a routing matter, not a bug.